**`onNext(RawMessageStreamEvent chunk)` and `error.get()` in a stream handler**

`onNext(RawMessageStreamEvent chunk)` is the method of `AsyncStreamResponse.Handler` through which the Anthropic Java SDK delivers every event of an asynchronous Claude stream. Its companion, `onComplete(Optional<Throwable> error)`, handles the end of the stream. When the `Optional` holds a value, `error.get()` returns the failure, which can be wrapped in a `RuntimeException` and rethrown.

```java
client.async().messages().createStreaming(params).subscribe(new AsyncStreamResponse.Handler<>() {
    @Override
    public void onNext(RawMessageStreamEvent chunk) {
        IO.println(chunk);
    }

    @Override
    public void onComplete(Optional<Throwable> error) {
        if (error.isPresent()) {
            IO.println("Something went wrong!");
            throw new RuntimeException(error.get());
        } else {
            IO.println("No more chunks!");
        }
    }
});
```